**Q: I'd like my Claude Code mod to show something next to the prompt, and maybe something in the empty background. Possible? And does it work in every app?**

Both exist as render sites, the interface extension points that a mod's `ui.render` hook receives as `e.component`, but neither works everywhere.

`BesidePrompt` is a cell to the right of the prompt. It renders on Desktop, and in the Terminal when fullscreen rendering is in use. `Underlay` is a layer that shows only where the interface is blank, and it renders solely in the Terminal in fullscreen rendering. VS Code renders neither.

The order of those cells and layers has its own sites, `BesidePromptList` and `UnderlayList`. Each renders on the same apps as the site it orders. All four require Claude Code v2.1.331 or later.